**Pulling the reply text and tool names out of agent events**

*Hi all! I want to log two things from a Claude Managed Agents run in Python: what the agent says and which tools it calls. I assumed the words would sit right on the event object. Where are they really?*

They sit one level down. In Claude Managed Agents (beta), the agent's words come in `agent.message` events, and each one carries a list of blocks in `event.content`. Walk that list, keep the blocks whose `type` is `"text"`, and read `block.text`. Tool calls are a separate event type, `agent.tool_use`, which names the tool in `event.name`.

```python
for event in stream:
    match event.type:
        case "agent.message":
            for block in event.content:
                if block.type == "text":
                    print(block.text, end="")
        case "agent.tool_use":
            print(f"\n[Using tool: {event.name}]")
        case "session.status_idle":
            break
```

Obtain `stream` from `client.beta.sessions.events.stream(session.id)`.